Supervising attorney, director and oversight committee are the roles that fill the escalation entries when a user of Anthropic's regulatory-legal plugin works in government, legal aid or a clinic. The escalation structure stays as it is, and its roles are relabeled to match that setting's supervision chain. These users are also asked how supervision is organized and whether their practice is restricted. The questions are part of `/regulatory-legal:cold-start-interview` in the claude-for-legal repository.